**Answering common legal inquiries from templates**

Data subject requests, discovery holds, vendor questions and requests for a non-disclosure agreement (NDA) are common inquiries for in-house legal teams. Anthropic's Legal Productivity Plugin can generate replies to each of these from templates the team has set up, and it does the same for any custom category the team chooses to define. To get a reply, the user names the kind of inquiry after the command, in the form `/respond [inquiry-type]`.